**My role already has `ListComplianceActivities`, so it can turn the Compliance API on as well, yes? This is Claude Platform on AWS.**

No, those are separate permissions. `aws-external-anthropic:ListComplianceActivities` is the action for reading the Compliance API Activity Feed. Enabling the Compliance API requires your IAM principal to have a different action, granted on `Resource: "*"`:

```
aws-external-anthropic:UpdateComplianceSettings
```

If the `AnthropicFullAccess` policy is attached to your principal, you already have it, because that policy includes this action. With the permission in place, use the **Compliance API** toggle on the Compliance page in the Claude Console (platform.claude.com/data-controls/compliance), then allow about 1 minute before requesting the Activity Feed.